# Console walkthrough: symbols go in, strings come out in the Claude Ruby SDK

This walkthrough uses structured outputs, the Claude API feature that holds a response to a JSON schema, to parse a workshop sign-up note. The schema is written by hand as a Ruby hash, and the point to watch is where symbols appear and where strings do.

**First, the schema.** Its keys may be symbols. Its values are strings, arrays, booleans and further hashes. The `required` list names the properties as strings, and every object sets `additionalProperties` to `false`.

```ruby
schema = {
  type: "object",
  properties: {
    attendee: { type: "string" },
    bringing_laptop: { type: "boolean" }
  },
  required: ["attendee", "bringing_laptop"],
  additionalProperties: false
}
```

**Next, the request.** A client, a model constant, a token limit, the messages and an `output_config` are enough. The `format` entry is a plain hash that declares `type: "json_schema"` and holds the schema.

```ruby
client = Anthropic::Client.new

response = client.messages.create(
  model: Anthropic::Model::CLAUDE_OPUS_5_6,
  max_tokens: 1024,
  messages: [{ role: "user", content: "Extract the sign-up: Dana here, laptop in tow." }],
  output_config: { format: { type: "json_schema", schema: schema } }
)
```

**Then, the block.** The answer sits in a content block, and the block's `type` is compared with the symbol `:text`. Its `.text` is a JSON string.

```ruby
text = response.content.find { it.type == :text }.text
signup = JSON.parse(text)
```

**Last, the lookup.** `JSON.parse` produces a hash with string keys, regardless of how the schema's keys were written.

```ruby
signup["bringing_laptop"]  # the boolean value
signup[:bringing_laptop]   # nil, because no symbol key exists
```

Symbols are therefore right for the schema keys and the block type, and strings are right for reading fields from the parsed result.